**Q: I'm just getting started with Claude Docs. Is there a quick way to drop in a table, tag a coworker, or add an emoji while I type?**

Yes, three single characters handle inserting things. Type / to insert a block, such as a table, a code block, a checklist, or a date. Type @ to mention something: a person, a date, another doc, or a doc tab, which is one of the tabs within a doc. Type : to insert an emoji by its name. For your three cases, that means / for the table, @ for the coworker, and : for the emoji. Dates are reachable from both / and @.